**One floor plan, three routes: a case comparison**

An architecture firm uploads a floor-plan image to the Claude Files API and receives a `file_id`. The Files API is available on every model, and both the Messages API and Managed Agents can use the upload. On the Claude API, Claude Platform on AWS and Claude Models on Google Cloud (Anthropic managed), the firm has three routes.

**Route one: a Messages request.** To ask a single question about the plan, the firm puts the `file_id` in an `image` block. The Messages API accepts a `file_id` in `document` and `container_upload` blocks as well, and the file type has to match the block type. The upload was free, but this step is billed, because file content used in a Messages request is priced as input tokens.

**Route two: a Managed Agents event.** To show the plan to an agent as part of a message, the firm refers to the `file_id` inside a `user.message` event. The choice of blocks is shorter here: `image` or `document`. A request builder copied from route one should not offer `container_upload` for these events.

**Route three: a sandbox mount.** When the agent should work with the plan as a file, the firm mounts it as a session resource. It then appears in the session's sandbox under `/mnt/session/uploads`, where it is read-only. An annotated copy or a room schedule belongs in `/mnt/session/outputs/`, since files that the agent writes there can be downloaded with the Files API.

Microsoft Foundry (hosted on Anthropic) lists Files API availability for the Messages API, which is route one.